A token provider is a function given to the Anthropic SDK so that your own code fetches the JWT-SVID, the identity token from Idira Secure Workload Access (SWA) that is exchanged for Claude API access. It needs a third-party SPIFFE library and isn't available in every language. The alternative is file-based: spiffe-helper keeps a current JWT-SVID in a file and the SDK reads it. With that route, restrict read access to the workload, because any process that reads the file can call the Claude API as that workload.